**Worked example: reasoning about a first agent deployment**

Suppose a security team is preparing to deploy its first AI agent and works through the argument of Anthropic's guide "Zero Trust for AI agents."

**Step 1: Reset the clock.** The team begins with timing. The guide says that frontier AI models are compressing the time between a vulnerability and its exploit from months to hours, at a marginal cost measured in dollars. A plan that counts on months between the two rests on the timeline that the guide says is shrinking.

**Step 2: Count the risk twice.** Anthropic says this speed-up matters in two ways for any organization deploying agents, so the team makes two lists. The first covers the infrastructure the agent will run on, which is exposed to AI-accelerated offense like the rest of the estate. The second covers the agent itself, which brings autonomy to interpret goals, select tools, and execute multi-step operations.

**Step 3: Turn the guide's topics into a work plan.** The guide covers four topics, and the team assigns an owner to each:

- establishing secure foundational capabilities through a tiered framework;
- identifying trending threats with practical mitigation strategies;
- building an implementation workflow for deploying agents securely;
- running defensive operations at the speed autonomous threats demand.

**Result.** The team ends with a revised timing assumption, one list for infrastructure exposure, one for agent autonomy, and four areas of work taken from the guide.